The type of MCP server decides how to identify it in a Claude Code allowlist (`allowedMcpServers`) or denylist (`deniedMcpServers`). HTTP and SSE servers are matched by address, where `*` wildcards work, using `serverUrl`. Stdio servers are matched by the exact command and arguments that launch them, using `serverCommand`. Either kind can be matched by the label a user gave it, using `serverName`, but wildcards aren't expanded there and users can pick any label. Every entry is a single-key object, for example:

```json
{ "serverCommand": ["npx", "-y", "@modelcontextprotocol/server-filesystem", "."] }
```